**Q: We don't use the console on our self-hosted Claude Managed Agents server. Which setting stops the server from serving it?**

Set `console.serve` to `false`. This setting controls whether the server serves the console on your server, and its default is `true`. Its environment variable is `CMA_CONSOLE__SERVE`.

```yaml
console:
  serve: false
```

On Docker Compose, the settings file is `compose.config.yaml`, beside `docker-compose.yml`. After editing it, run `docker compose restart cma-server` from that directory and check that `docker compose ps cma-server` shows `healthy`, because the restart succeeds even if the server can't start. On Kubernetes, edit the server Helm chart's `server.config` value in your values file, then apply the change and restart the servers.